Checking an organization's effective settings through the Compliance API needs the same permission as reading its roles, its groups, or the organizations themselves. All four endpoint families share one scope, `read:compliance_org_data`, which is set on a Compliance Access Key made in claude.ai. Once the task extends to seeing who belongs to a group, the key also needs `read:compliance_user_data`, because group members fall under that scope instead.